A lab manager on a Team plan moved her projects from the standalone Claude Science app into Claude, then noticed that Claude couldn't reach the cloud storage where the lab keeps instrument exports, nor the lab's own inventory service that she had wired up.

Those links aren't part of the move. Connector sign-ins, custom connectors and cloud storage connections don't come over automatically, and they have to be set up again in Claude, where Claude supports them. On Team and Enterprise, an Owner usually adds custom connectors for the organization, and each member then connects with their own account. She should ask an Owner to add the inventory connector, sign in to it herself, and reconnect the cloud storage and other connectors she used.